**In our tracing backend, spans from Claude Code's background subagents show up detached from the call that launched them. Was that ever fixed?**

It was, in Claude Code 2.1.145. That release fixed trace parenting so that spans from background subagents nest under the Agent tool span that dispatched them. It also added two attributes to the `claude_code.tool` OTEL (OpenTelemetry) spans: `agent_id` and `parent_agent_id`. With 2.1.145, then, a background subagent's spans sit beneath the dispatching Agent tool span in the trace, and the tool spans carry both an agent identifier and a parent agent identifier.